`CLAUDE_CODE_AUTO_CONNECT_IDE` overrides Claude Code's automatic IDE connection. Without it, Claude Code connects automatically when launched inside a supported IDE's integrated terminal. The value `false` prevents that connection. The value `true` forces a connection attempt when auto-detection fails, for instance when tmux obscures the parent terminal. This environment variable takes precedence over the `autoConnectIde` global config setting.

```bash
export CLAUDE_CODE_AUTO_CONNECT_IDE=false
claude
```